**Q: My Claude Desktop extension needs the user's API key. How do I keep it from being stored unprotected?**

Flag the field as sensitive in the extension's `manifest.json`, the metadata file you add when packaging a local MCP (Model Context Protocol) server as a desktop extension. Put this on each configuration field that holds a secret:

```
"sensitive": true
```

Claude Desktop then encrypts those values automatically, using the secure storage of whichever operating system it runs on. On macOS that is Keychain, on Windows it is Credential Manager, and on Linux it is the distro's keychain manager.